A migration of Claude Design projects to claude.ai artifacts can cover design systems, templates, ordinary projects, or any mix of them. The Compliance API feed (`GET /v1/compliance/activities`) reports that coverage with the strings "design_system", "template" and "project". Older activities, logged before this detail was introduced, show an empty list, so emptiness does not reveal what those runs covered. The list is the `project_types` field of `design_systems_migration_started`.